Tool-call traces and artifacts that a variant wrote and reused are two kinds of evidence showing why one version of a Claude-powered app beat another on an eval. An eval offering such evidence is the better choice for hill-climbing, the process of repeatedly changing the app and re-measuring. The alternative is a black-box delta, a bare score difference that cannot be attributed to a cause and may not generalize.